**Our shared config template stamps `defer_loading: true` onto each entry in `tools`. The Claude API now answers with a 400 saying all tools cannot be deferred. Which entry do I change?**

Change the entry for the tool search tool. Your template has marked every tool for on-demand loading, including the search tool that Claude uses to discover the others, and that is the cause of this 400 error. The search tool must never carry `defer_loading: true`. Exempt it from the template and declare it with only its type and name:

```json
{
  "type": "tool_search_tool_regex_20251119",
  "name": "tool_search_tool_regex"
}
```

That resolves the error. Keeping your 3–5 most frequently used tools non-deferred also lets Claude call them without searching first.